**`response` is `<REDACTED>` on every Claude Code assistant event. How do I get the text, and will long answers come through whole?**

Redaction is the default for the `response` attribute on `claude_code.assistant_response`. Opt in with an environment variable:

```bash
export OTEL_LOG_ASSISTANT_RESPONSES=1
```

Long answers may be cut off, because the exported text is truncated at the content limit, which is 60 KB by default. A separate attribute, `response_length`, reports the length of the response text in characters. If `OTEL_LOG_ASSISTANT_RESPONSES` is left unset, Claude Code follows `OTEL_LOG_USER_PROMPTS` to decide whether response text is included in the OpenTelemetry export.